**Reading the progress lines of a RAG accuracy run**

A line such as "Processed 70/100 questions. Current Accuracy: 0.6429" reports how many test questions have been graded so far and the share judged correct up to that point. Lines like it appeared periodically during a run of 100 questions that moved at about 5 seconds each. The numbers depend on the models involved, Claude 3 Haiku for generation and Claude 3.5 Sonnet as judge, and current models will produce other values. The run is the end-to-end evaluation from the Claude Cookbook guide to retrieval augmented generation (RAG) of July 2, 2024.